**The `errors` list on a Claude Agent SDK error result**

The `errors` list is part of the error result message that the Claude Agent SDK yields when a structured output run fails, meaning a run that asked for JSON matching a schema ended without valid data. It lets you tell apart the two causes behind the subtype `error_max_structured_output_retries`: validation failures against your JSON Schema, or a model fallback that retracted an already-completed output with no successful retry. Read this list first, before spending time debugging the schema.